Before heading out each morning, Tomás, who walks dogs for a living, opens a separate site to decide whether to pack rain gear. He already has Claude open on his laptop and would like to skip the extra tab.

Claude can show current conditions and forecasts for a specific location, as long as web search is enabled. The question can be direct, like "What's the weather in Tokyo?", or casual, like "Should I bring an umbrella today?" or "What's it like in Denver this weekend?"

On his laptop, through Claude on the web or the desktop app, Tomás sees a visual weather display. Midway through a walk he asks again on his phone and gets a written answer. That is expected: Claude for iOS and Android provides the same weather information as text in the conversation, without the visual display.